A request such as comparing liability-cap positions across the last five vendor matters requires looking into several matter folders. Under the matter-workspace skill of Anthropic's privacy-legal plugin (claude-for-legal repository), two conditions must both hold for that. One is an explicit request from the user, since without it only the active matter is loaded. The other is a flag in the practice-level CLAUDE.md, the plugin's practice profile: `Cross-matter context:` has to be `on`.